**Q: More coverage sounds better, so I plan to set `input_tagging: all_messages_and_system` on our Claude apps gateway's Bedrock guardrail. Any downside?**

There is one. That value makes the gateway tag the system prompt along with every message, so a filter that flags Claude Code's own system prompt can block requests. It also departs from Amazon Bedrock's guidance for the prompt attacks filter, which is to tag user input so that the system prompt is excluded.

The other three values, `last_message`, `user_messages`, and `all_messages`, leave the system prompt untagged, which also means you can't count on the guardrail to evaluate it. Whichever you pick, `input_tagging` requires Claude Code v2.1.316 or later on the gateway server, and you should try it on a test gateway first.